`tool_use_id` ties a late result to its call when an application uses async tools on the Messages API (Claude Opus 4.8 and newer models). A late result is any `tool_result` block sent for a call after its first one, and it reuses the ID of the original call. If the slow call was `toolu_01`, the outcome looks like this:

```json
{ "type": "tool_result", "tool_use_id": "toolu_01", "content": "227 passed, 1 failed: test_login" }
```

Claude's call to the wait tool is a separate call, so it is answered under its own ID, for example `toolu_02`.